**Writing integration tests. What sequence of events should I assert on for a custom tool call in an async tools session?**

Avoid asserting one strict sequence. In Claude Managed Agents (beta), async tools let the agent respond while a call is open. Here is one possible order after asking for a deploy, where `E1` is the ID of the call's event and your client sends the two `user` events:

```text
agent.custom_tool_use      E1, deploy
session.status_idle        requires_action, event_ids: [E1]
session.status_running
user.message               "While that runs, draft the release note."
agent.message              the draft
session.status_idle        requires_action, event_ids: [E1]
session.status_running
user.custom_tool_result    E1
agent.message              the outcome of the deploy
session.status_idle        end_turn
```

Other orders are also correct. In particular, a test shouldn't require the agent's reply to come before the call's result.